A platform engineer runs a current Claude Code release through Amazon Bedrock. A friend at another company describes a helper agent that reads web pages for Claude, but it never appears in the engineer's sessions, and reinstalling changes nothing.

The helper is Claude Code's built-in `web-fetch` subagent, and it is off in setups such as these:

* The user turned it off with an `Agent(web-fetch)` deny rule.
* The session connects through an LLM gateway on Claude Code v2.1.330 or later.
* Claude Code doesn't fetch feature flags, such as on Amazon Bedrock or with `DISABLE_TELEMETRY` set.

Bedrock falls under the third case, so the absence is expected. Web lookups still work without the subagent: Claude calls the WebFetch tool itself, and the model Claude Code uses for background tasks reads the page.